A data analyst wants evidence, check by check, of whether her spreadsheet skill earns its place. She also worries that it might be making some results worse.

The benchmark guidance for the analyzer agent in the skill-creator plugin addresses both questions by comparing two configurations, `with_skill` and `without_skill`, for each expectation across all runs. When an expectation always passes with the skill but fails without it, the skill clearly adds value there. When an expectation always fails with the skill but passes without it, the skill may be hurting.

The two readings carry different strength: the first is stated firmly, while the second is only a possibility. One of the analyzer's sample notes describes the baseline side of such a comparison: "Without-skill runs consistently fail on table extraction expectations (0% pass rate)".